**Bluefish plugin for Claude: how many tools, and what are they called?**

There are ten. Bluefish, a marketing plugin that brings Bluefish data directly into Claude, shows these tool names on its Claude marketplace listing:

```
ai_citations
ai_sources
brand_positioning_scores
brand_safety_scores
explain_concepts
get_brand_account_config
list_accounts
list_job_dates
search_concepts
search_responses
```

Eight of the names fall into pairs by prefix. Two start with `ai_` (citations and sources), two with `brand_` (positioning scores and safety scores), two with `list_` (accounts and job dates) and two with `search_` (concepts and responses). The remaining two are `explain_concepts` and `get_brand_account_config`.